A token with the `org:admin` scope is a short-lived credential for managing a whole Claude Console organization. It acts as a person or as a service account. The token fits a person working at a terminal, or an automated job whose platform has an identity provider. If `org:admin` is its only scope, the token can't call Claude.